**How vault credentials reach a Claude Managed Agents session**

Claude Managed Agents (in beta, header `managed-agents-2026-04-01`) stores third-party credentials in vaults. A vault is the collection of credentials that belongs to one end user. A session uses a vault's credentials when the vault is named at session creation through `vault_ids`, which takes a list of vault IDs. In the Python SDK:

```python
session = client.beta.sessions.create(
    agent=agent.id,
    environment_id=environment.id,
    vault_ids=[vault.id],
    title="Alice's Slack digest",
)
```

Because the vault reference is a per-session parameter, one agent can serve many users, with each session carrying the vault of the person it acts for. The parameter name varies by language: Java uses `vaultIds`, PHP uses `vaultIDs`, C# uses `VaultIds` and Go uses `VaultIDs`.

Each MCP credential is keyed by an `mcp_server_url`. When the agent connects to an MCP server, the platform looks for a credential with that URL. Three rules govern the result.

First, a missing match does not stop the attempt. The connection is tried without authentication, and it produces an error if the server demands authentication.

Second, order breaks ties. If more than one of the session's vaults holds a matching credential, the first vault with a match supplies it.

Third, multiagent sessions share the credentials. Vault credentials apply to every thread of the session, and any agent whose own definition declares the matching MCP server authenticates with them.